Sofia, a QA engineer using Claude Code in VS Code on her laptop, asks Claude to hand a log check to her custom subagent and hold still until the answer comes back. Claude delegates the work but doesn't pause for it, however she rephrases the request.

Fork mode is the cause. It lets Claude start forks, which are subagents that inherit the whole conversation, and it carries a restriction. While fork mode is on, Claude can't wait for any subagent other than `web-fetch` in interactive terminal, VS Code, or desktop sessions on your machine. The mode is on by default from Claude Code v2.1.302, and in an interactive terminal session from v2.1.232.

To remove that restriction, Sofia turns fork mode off by setting `CLAUDE_CODE_FORK_SUBAGENT` to `0`. Adding `"Agent(fork)"` to `permissions.deny` would not help her, because that rule stops forks only and leaves fork mode on.